**MCP clients refuse to connect although the provider supports PKCE**

An identity provider can implement PKCE, the code challenge and verifier used in the OAuth flow, and still be rejected by clients that follow the Model Context Protocol (MCP) specification. The cause is a gap in the published metadata, which MCP requires to be served through RFC 8414 or OpenID Connect Discovery. Fetching the actual metadata document shows whether the product has this gap. The entry that must be present, and that some products omit, is `code_challenge_methods_supported`.